Connection details and tool choices live in separate places when Claude's Messages API uses a remote Model Context Protocol server. The address and credentials form the MCP server definition, an entry of `mcp_servers`:

```json
{
  "type": "url",
  "url": "https://example-server.modelcontextprotocol.io/sse",
  "name": "example-mcp",
  "authorization_token": "YOUR_TOKEN"
}
```

Selecting and configuring tools is the job of the MCP toolset, placed in the `tools` array. These two parts make up the beta MCP connector.